The costliest run that Claude Fable 5 made alone on 10 routine BrowseComp browsing problems cost $84 USD and still got the wrong answer, and its 90th-percentile run cost $33 USD. A second configuration that Anthropic measured on those problems peaked at $42 USD and cost $12 USD at the 90th percentile, about a third as much, within a measurement band of about 20%. That Claude Platform configuration was the orchestrator strategy: Claude Fable 5 delegating to a single Claude Sonnet 5 worker.